Subagents run side by side cut latency for a Claude API agent whose independent subtasks currently execute one after another. Each subagent handles a subtask and has its own model and its own effort setting. The trade-off is cost, which can rise because every subagent reads its own context. Prompt caching offers limited relief here, since requests sent together don't share a cache.